**I've heard there's a special validation value to add when configuring a CMEK key. We're on Claude Platform on AWS and I can't find one. What am I missing?**

Nothing: on Claude Platform on AWS that separate value doesn't exist. For organizations that aren't on Claude Platform on AWS, the required configuration for a customer-managed encryption key (CMEK), given in the CMEK integration guide, does include a separate value used during key validation.

On your platform, your organization's own key is validated against the Workspace's own `compartment_id`, the identifier of its encryption compartment in the `BetaWorkspace` object, at the moment the key is attached. Order therefore matters. If your key policy uses the compartment condition, add that Workspace's `compartment_id` to the policy first, and attach the key afterward.